**Rate limit of List Plugin Installation Settings**

List Plugin Installation Settings (`GET /v1/organizations/plugins/{plugin_id}/installation_settings`), in the Claude API's Plugins API for Claude Enterprise organizations, is limited to 300 requests per minute. The limit applies to the organization the key was created in, or to the parent organization if the key has no organization of its own. It is not reserved for this endpoint: all Plugins API `GET` requests and validation requests share it.